**What exactly should I pass to `append_messages()` in Claude's Python tool runner? Only my new message, or more?**

More. Calling `runner.append_messages()` inside the loop tells the beta tool runner that you're managing history, so it skips its automatic append for that iteration. Pass the assistant message, the tool result, and then any follow-up:

```python
for message in runner:
    if message.stop_reason != "tool_use":
        continue

    tool_response = runner.generate_tool_call_response()
    if tool_response is not None:
        runner.append_messages(
            message,
            tool_response,
            {"role": "user", "content": "Please be concise."},
        )
```

`generate_tool_call_response()` runs the tool calls, which is why the `tool_use` check comes first. Turns without a tool call leave state untouched, letting the loop exit. Setting `max_iterations=10` when you create the runner bounds the loop.